Asking clarifying questions before attempting to execute is how one Claude-powered tool responds when it isn't certain about the path to take. That claim was made in September 2023 by Aaron Linsky, CTO - AI/ML at Bridgewater Associates, an asset management firm. Linsky was speaking about Bridgewater's then-upcoming Investment Analyst Assistant on Amazon Bedrock, which was being created to support junior members of the firm's team.